"Where can the agent write things down so they are still there tomorrow?" asks Daniel, who is building an assistant for a museum's cataloguing staff. Each new conversation currently starts from nothing.

The memory tool on the Claude Developer Platform, introduced by Anthropic on September 29, 2025, gives Claude a place to store and consult information outside the context window. It is a file-based system. Claude works in a dedicated memory directory, where it can perform four operations on files: create, read, update, and delete.

Two properties of that directory matter to Daniel. It is stored in the developer's own infrastructure, so it lives on his side. It also persists across conversations, so a file Claude creates during one cataloguing session can be read or updated in a later one.